**Choosing how to authenticate to the Claude API**

*I've always figured an API key is the only way into the Claude API, so I paste one into my laptop, CI, everything. Right?*

A Developer API key is one option among several, and you choose by where the code runs. On your own computer, sign in with the CLI:

```
ant auth login
```

In CI, or on a server with an identity provider, use Workload Identity Federation. Anywhere else, other methods apply, such as App Attest for an iOS or macOS app, or a Developer API key. In your setup, that means the CLI sign-in for the laptop and Workload Identity Federation for CI.